**A link that lets a profile's entity enroll in a program**

So that the entity represented by a user profile can enroll in a program, the developer gives that entity a URL. In the beta User Profiles API, this URL arrives wrapped in a `BetaUserProfileEnrollmentURL` object, which is the return type of `POST /v1/user_profiles/{user_profile_id}/enrollment_url` (Create Enrollment URL). That call is for reaching the Verification Portal from Claude Platform on AWS, and developers on the Claude API should create an action URL instead.